Files API limits on Claude Platform apply at two levels: each uploaded file can be no larger than 500 MB, and all files belonging to one organization can total no more than 1 TB. Storage is not released automatically after a file has been used in a Messages API request. A file persists until it is deleted or, if an expiry was set when it was uploaded, until that expiry arrives.